**Q: Latency matters more to us than getting an answer. Is there a way to forbid a slow fallback after a Claude refusal, and what do we lose?**

A: Set `speed: "fast"` on the fallback entry. That makes the entry fast only, both in server-side fallback and in client-side fallback through the SDK's refusal fallback middleware. Neither method drops it to standard speed.

Server-side fallback has two consequences to plan for. If the entry names a model that has no fast mode, the whole request returns a 400 error, not just that attempt. If your fast mode limit on the model is 0 or has been reached, you get the previous refusal back. Use `"fast"` only on models where you have fast mode, and keep code that handles a refusal.